**Questions and answers on the On-Call Kit and its test fixtures**

*What is the On-Call Kit?*
It is Anthropic's anthropics/oncall-kit repository on GitHub, which puts Claude in a team's incident channel. According to its README, Claude investigates when an alert fires and posts a first-pass diagnosis with a link behind every claim. A human decides what to do, and Claude then watches the fix land and writes down what was learned. The repository is a reference implementation that is not maintained and does not accept contributions.

*Where do a team's playbooks come from?*
The kit includes a guided setup that drafts them from the team's own incident history, including alert threads, so the team does not write them from scratch.

*Are the incidents in its test fixtures real?*
No. The threads under `test-fixtures/corpus/threads/` are fictional and are included as test fixtures. INC-2021.md is one example, and its title line says so outright with the label "FICTIONAL — test fixture". The events in it should not be cited as a real incident.

*What does such a fixture look like?*
INC-2021.md is written as chat messages in an incident channel. It begins with a bot announcing a `runner-capacity` alert and continues through a responder's first guess, which is cloud quota and proves wrong. The checks come next, followed by a root cause (a stuck autoscaler), a fix (restarting it) and a closing message that resolves the incident once metrics return to baseline.